After several updates, a Claude Managed Agents agent has several versions, and a script may want a table of version numbers and their timestamps. The PHP SDK supplies both values on every listed item, as `version` and the date-time `updatedAt`. The listing comes from `$client->beta->agents->versions->list()`, called with the agent's ID and iterated through `pagingEachItem()`.

```php
$history = [];
foreach ($client->beta->agents->versions->list($agent->id)->pagingEachItem() as $version) {
    $history[$version->version] = $version->updatedAt->format(DateTimeInterface::ATOM);
}
```